An owner of a small print shop keeps her accounts in Zoho Books. Her software records the month her financial year starts, as a number, but the profile she is setting up needs the date the year finishes.

The smb-onboard skill in Anthropic's Small Business plugin explains the conversion. According to the skill, Zoho Books `get_organization` returns three useful fields: `country_code`, `currency_code` and `fiscal_year_start_month`. The first two fill the Country and Currency lines of the owner profile.

The third needs care, because `fiscal_year_start_month` is a zero-based month index: counting begins at 0 for January. The financial year end is the last day of the month before the start month. If the print shop's record holds 3, the year starts in April, and the year end is 31 March. Reading the 3 as March would put the date one month early.